Wanting several sessions to work at once is not enough to single out one Claude Code feature, since a number of them offer that. The deciding questions are who launches and follows the sessions, and whether they share a starting point. When you want Claude to do the starting and tracking for you, with each session beginning from identical instructions, the feature that fits is Projects, currently in public beta for Pro, Max, Ultra, Team, and Enterprise plans.